**What an agent is in Claude Managed Agents**

Claude Managed Agents, currently in beta, is built around a resource called an agent. An agent is a reusable, versioned configuration that sets a persona and a set of capabilities. It packages five things that together shape how Claude behaves during a session: the model, the system prompt, the tools, the MCP servers and the skills.

The agent is a lasting resource, separate from any one session. A developer creates it a single time and then supplies its ID whenever a new session starts. A team that runs many sessions therefore has one definition to manage.

Only two fields are mandatory. `name` is a human-readable label, and `model` selects the Claude model that powers the agent. Seven further fields are available: `system`, `tools`, `mcp_servers`, `skills`, `multiagent`, `description` and `metadata`. The `description` field says what the agent does, while `metadata` holds arbitrary key-value pairs that developers use for their own tracking.

The `system` field deserves particular care. It contains the system prompt, which establishes the agent's behavior and persona. That prompt is distinct from user messages, whose job is to describe the work to be done. A sentence such as "You are a helpful coding agent." belongs in `system`, and a request to fix a particular bug belongs in a user message.

Versioning is tracked by a number on the agent. A newly created agent has `version` 1, and the number goes up each time an update changes the agent.